Mei, a developer, has connected an AI client to Claude Academy's MCP (Model Context Protocol) server so it can look up lessons while she works. On the Academy website her organization gets keyword-only search, and she assumes the client's lookups behave the same way.

They may not. The client searches with the `search_academy` MCP tool, and the MCP server is unauthenticated, so her organization plays no part in how those searches are handled. Where `search_academy` ranks results by meaning, the searches an AI client makes with it go to Google Cloud, one of Anthropic's service providers, regardless of the user's organization. Mei notes that in her setup guide so teammates don't infer the tool's behavior from the website's search box.